**Capping processes and threads for a runner Pod on Kubernetes**

An operator who wants to cap how many processes and threads a Claude Code self-hosted runner's Pod can create can't do it in the Pod spec. The cap is the cgroup's `pids.max` value, which covers every container in that one Pod together and counts each thread as well as each process. It is configured at the node level, through `podPidsLimit` in the kubelet configuration of each node that hosts runners. Self-hosted environments, where runners you deploy execute Claude Code cloud sessions, are a public beta for Team and Enterprise plans.